**When Claude Code records Bash file changes**

Recording of the files that Bash commands change in a Git repository is narrow unless a setting widens it. It happens in just two permission modes, auto mode and `bypassPermissions` mode, and then only if Claude Code has directed Claude to make file edits through Bash. The result reaches `PostToolUse` hooks as `tool_response.bashEditDiff`, a public beta in v2.1.269 or later. One setting either extends recording to all permission modes or, with the value `false`, disables it: `bashEditDiffEnabled`.